**Claude Code's fast mode availability check and `ANTHROPIC_BASE_URL`**

The fast mode availability check in Claude Code contacts `api.anthropic.com` directly. It does not follow `ANTHROPIC_BASE_URL`, the variable that points Claude Code at an organization's LLM gateway (a proxy in front of the model provider). On a network that blocks direct egress, the check therefore fails, and `/fast` prints `Fast mode unavailable due to network connectivity issues` although inference requests through the gateway keep working. Two fixes exist: allowlist `api.anthropic.com` if egress is blocked, or set one of Claude Code's fast mode skip variables.